An operations manager at a home-care agency remembers that HIPAA was switched on in Claude for the staff who write messages and summaries in the chat window. Now two developers are joining, and he takes it for granted that their coding tool falls under the same setup.

He should check, because a Claude organization can have HIPAA enabled for chat only. In that arrangement, no HIPAA configuration is applied to Claude Code or to Cowork. It is one of two alternatives to the unified HIPAA configuration; the other is the earlier configuration for local Claude Code and Cowork sessions. The unified configuration, a Claude Enterprise setting for organizations with a Business Associate Agreement (BAA) with Anthropic, includes chat along with Claude Code (local mode) and Cowork (local mode). The organization's Primary Owner is the person who applies it.